**Checklist, please: everything needed so that users actually see Claude's progress notes. Python SDK, Messages API.**

Three items, two in the request and one in your interface:

1. In the `thinking` parameter, set `display` to `"updates"`.
2. Send the `thinking-display-updates-2026-08-18` beta, because the setting is in beta.
3. Show every thinking block that has text.

```python
response = client.beta.messages.create(
    model="claude-opus-5-5",
    max_tokens=16000,
    thinking={"type": "adaptive", "display": "updates"},
    betas=["thinking-display-updates-2026-08-18"],
    tools=tools,
    messages=messages,
)
```

Here `client` is `anthropic.Anthropic()`, while `tools` and `messages` stand for your own tool definitions and conversation. The third item matters as much as the first two: progress updates, Claude's short notes between tool calls, arrive in thinking blocks, so an interface that ignores those blocks still shows nothing.